**Q: Checking my reading of Anthropic's clinical-trial-protocol skill: an expected serious adverse event isn't automatically an unanticipated problem, right?**

Correct. The clinical-trial-protocol skill in the anthropics/healthcare repository names two kinds of event that are not unanticipated problems (UPs). The first is an individual serious adverse event (SAE) that is expected and consistent with known risks; in the skill's words, "these are just SAEs, not UPs". The second is a protocol deviation that neither increases risk nor affects participant rights. Both exclusions carry conditions. A single serious injury that was not anticipated appears among the skill's examples of unanticipated problems, and so does a protocol deviation that does increase risk to participants.